An operations consultant has four client requests on her desk: a long report drawn from many references, a tangled company process to automate, help with code and charts, and an assistant the client can set up for its own tasks. She wonders if one platform covers them all. Anthropic's customer story lists four ways You.com uses Claude that line up with these requests. It generates in-depth research reports by analyzing multiple sources. It automates complex workflows for enterprise customers. It provides coding assistance and analyzes data visualizations. And it offers customizable AI agents that users can configure for specific tasks. You.com chose Claude as a key model for its advanced reasoning, handling of complex tasks and natural tone.